RingCentral Phone for Claude is built for individual users, according to its Claude marketplace listing. The people it has in mind want a faster way to stay on top of day-to-day communications. Its focus is personal communication workflows, and the listing names three things it is not focused on: account administration, provisioning, and team-wide system management.